**Reconciling our group roster against Claude Enterprise**

*Our identity system is the record of who belongs to which group. Can an API show what Claude has on its side, so I can compare the two?*

Yes, the Compliance API's directory endpoints do this. For a Claude Enterprise organization, they expose the linked organizations, the users in each one, the roles defined on each, and the groups with their members. Groups can be role-based access control (RBAC) groups or groups provisioned through SCIM (System for Cross-domain Identity Management). Reconciling group membership against an external system of record is one intended use, along with seeding eDiscovery user lists and building reporting dashboards. Authenticate with a Compliance Access Key, and note that the group-member endpoints require the `read:compliance_user_data` scope.